Speed gains on the Claude API are meant to come without a drop in the quality of responses, and Anthropic advises getting a prompt to work well before trying to reduce latency. One way to keep quality in view is to introduce techniques for faster responses individually while verifying that output quality remains above a set threshold. That procedure is demonstrated on a sample agent in the runnable Claude Cookbook notebook called "latency optimization on the Claude API".